A `bundle_plugins` object is what the Claude Tag API (beta, Claude Enterprise only) returns when you read or update the plugins of a Bundle, which loads plugins into Claude's Slack sessions. It has a `type`, a `bundle_id`, and a `plugin_ids` array:

```json
{
  "type": "bundle_plugins",
  "bundle_id": "capp_011CZkZjLP1cWxj5EtMmdgbq",
  "plugin_ids": ["plugin_01Hq3vX8kZcN2mB7pR4tY9wL"]
}
```

Some entries may be plugins that don't load, deleted ones for example. An update is allowed to send those entries back.